Sending video is not possible for the audience role in a Zoom webinar, and neither is self-unmuting unless the person has been promoted. What remains available is watching video, hearing audio, raising a hand, submitting Q&A questions and, if chat is enabled, messaging the panelists or everyone. These limits define the attendee role in the "Attendee Limitations" table of the Meeting SDK webinars reference, part of the Zoom plugin in Anthropic's knowledge-work-plugins repository.